Users of a pet-sitting scheduler see a "Try again" button when the assistant errors out. In one long chat on Claude Fable 5.2, each press brings back the same 400 and not a word of reply.

The app re-renders its system prompt between turns and sends `prefix_mismatch_behavior: "error"` under the `thinking-binding-controls-2026-08-01` beta header. On models with preserved thinking, each `thinking` block's `signature` records the system prompt, tools and messages that came before it. In `"error"` mode, the Claude API rejects a request whose replayed block fails that prefix check with a 400, before any output is generated. The button resends an identical body, so it fails identically.

The request has to change: remove the failing block, or switch the setting so that the API drops it, losing the reasoning after the edit point.

```json
"thinking": {"type": "adaptive", "block_binding": {"prefix_mismatch_behavior": "drop_block"}}
```